**Identity claims for authorizing Claude Desktop bootstrap requests**

A bootstrap server, the self-hosted endpoint that returns Claude Desktop configuration, checks a token claim against the directory to decide whether the caller is entitled. The claims depend on the identity provider.

| Identity provider | Stable per-user claim | Group/role claim |
| - | - | - |
| Microsoft Entra ID | `oid` (directory object ID) | `roles` (app roles) or `groups` |
| Okta | `uid` or `sub` | `groups` (via a custom claim rule) |
| Generic OIDC | `sub` | provider-specific |